Knowing when to pull a small group, what to say to a struggling student, and which mistakes each tier tends to make is information that Anthropic's `k12-lesson-differentiation` skill puts in the teacher plan for English language arts lessons. The kind of mistake depends on the strand: craft or structure problems for writing, comprehension problems for reading. Rule R5 of the skill's ELA reference requires this content as the per-level misconception / common error notes.